Code copied from an example can fail with a 403 error when it names `claude-opus-5-6` and runs against Google's managed Agent Platform offering. One thing to check is the project itself. On Claude Models on Google Cloud (Google managed), Claude Opus 5.6 is callable only from a project that has turned on data sharing or has zero data retention approved for that model.